A developer at an agriculture sensor company has finished removing departed staff from his Claude organization. He signed in with `ant auth login --profile admin --admin` to use the Admin API, and now he wants his laptop back to normal before coding again.

Two things need undoing: the `ant` CLI's active profile and the shell's environment variables.

The profile step depends on whether another profile exists. If so, he switches to the one that was active before. For `default`:

```bash
ant profile activate default
```

With no other profile, he runs this so the admin profile doesn't stay active:

```bash
ant auth logout --all
```

That command revokes the tokens on the server and removes every profile and credential.

The `unset ANTHROPIC_API_KEY` and `export ANTHROPIC_AUTH_TOKEN` steps affected only the shell where he ran them. He can close it, or unset `ANTHROPIC_AUTH_TOKEN` and set `ANTHROPIC_API_KEY` again if he uses it.